The `vaadin-usage-review` skill is part of the Vaadin Skills plugin in the Claude marketplace. It reviews Vaadin code in search of custom workarounds, meaning places where an official Vaadin API or component already exists for the job. The skill reports what it finds and does not edit anything.